**I assumed every user has to sign in before Claude Desktop fetches its bootstrap config. Is that still true if we send our own headers?**

Not always. In Claude Desktop on third-party (3P) deployments, the answer depends on `bootstrapOidc`, the key that describes your organization's OpenID Connect identity provider for the bootstrap server. When `bootstrapOidc` is unset, the app accepts the headers from `bootstrapHeaders` (static headers) or `bootstrapHeadersHelper` (a script that prints headers) as sufficient authentication, and no per-user sign-in is required for the bootstrap fetch.

If a per-user sign-in does run as well, its token takes priority for the `Authorization` header, ahead of whatever value the helper script printed for that header.